Subtitlers using a film captioning app watch a blank panel while Claude composes a long caption block as the argument to the app's own `write_captions` tool. The developer wants finer-grained delivery of that argument and plans to flip the same switch on the text editor and web search tools too.

The switch is the Claude API tool property `eager_input_streaming`. On a given tool, `true` enables fine-grained input streaming and `false` keeps standard buffered streaming. It belongs in the `write_captions` definition:

```json
"eager_input_streaming": true
```

The second half of the plan won't work. Only user-defined tools, the ones a developer writes, accept this property. Anthropic-provided tools don't take it, whether they are server tools such as `web_search_20260318` or client tools such as `text_editor_20250728`, so leave it off those entries.